In Anthropic's guide "The AI investment firm," the practice "have Claude write the code for calculations that must be exact" covers rule-based calculations with exactly one right answer. Examples are whether a position breaches a risk limit and how much an investor owes in fees. These tasks run as deterministic code, so the same data always gets the same answer and the logic can be tested and audited. The guide says Claude can write both the program and the tests that check it.